**Worked example: an urgent-email watcher for the email-agent demo**

A user of the email-agent demo in Anthropic's claude-agent-sdk-demos repository asks to be notified when their boss sends urgent emails. Claude, following the listener-creator skill, writes a listener: a TypeScript handler that runs on an email event.

Judging urgency is on the skill's list of jobs for AI through `context.callAgent()`, alongside detecting importance or sentiment, classifying content or intent, pulling structured data from bodies, and making nuanced context-based decisions. Had the user wanted every email from the boss, the Simple Notification pattern (sender filter, notify, optional star or label) would fit, since the skill reserves it for purely identity-based triggers. Here the preferred AI-Powered pattern applies: filter by sender or type, classify with an AI agent, act on the result, and notify if important.

```typescript
export async function handler(email: Email, context: ListenerContext): Promise<void> {
  if (!email.from.includes("boss@company.com")) return;

  const analysis = await context.callAgent<{ isUrgent: boolean; reason: string }>({
    prompt: `Is this email urgent?\nSubject: ${email.subject}\nBody: ${email.body.substring(0, 500)}`,
    schema: {
      type: "object",
      properties: {
        isUrgent: { type: "boolean" },
        reason: { type: "string" }
      },
      required: ["isUrgent", "reason"]
    },
    model: "haiku"
  });

  if (!analysis.isUrgent) return;
  await context.notify(`Urgent email: ${email.subject}\n${analysis.reason}`, {
    priority: "high"
  });
  await context.starEmail(email.messageId);
}
```

The `model: "haiku"` setting follows the skill's performance advice, which says that this option typically classifies in under 1 second.

Claude then reports the file with the `[listener:filename.ts]` notation so the UI can parse and link it:

```markdown
Created listener: [listener:boss-urgent-watcher.ts]

This listener will:
- Monitor emails from boss@company.com
- Use AI to detect urgent emails (not just keywords)
- Send high-priority notifications for truly urgent emails
- Star emails that require immediate action
```